**Am I right that Claude for Manufacturing's breakdown-diagnosis skill would rank an old note matching the symptom above a vague recent one?**

Yes. When mining close-out notes (what technicians write on closing a work order), the breakdown-diagnosis skill tells Claude to weight by symptom similarity first and recency second. A note from two years ago that describes this exact symptom beats a generic one from last month. There is also a search order: the failed asset first, then sibling assets of the same model. A new machine, or one with a thin history, is therefore not a dead end, because, as the skill's reference puts it, "the same model in the next bay has been failing in the same ways for years."